**What does "scope" mean in Claude Tag?**

*New admin here. People keep asking me which scope a setting should go on, and I don't know what my options are.*

You have three. In Claude Tag, a scope is a level that Claude's settings can target. The broadest is all of Slack, which appears as the **Slack** page and serves as the organization-wide root. The middle level is one Slack workspace. The narrowest is one channel, and that channel can be public or private. When someone asks which scope to use, they're asking whether the setting should target your whole organization's Slack, a single workspace, or a single channel.